Daisy Zhang, head of growth marketing at the AI-powered video editing platform Descript, described her use of Claude Tag in Anthropic's November 2026 guide for startups: "I used to write complicated SQL and refresh the numbers by hand every week or month. Now I've replaced several data-team dashboards with my own Claude artifacts, and I no longer refresh them by hand." The guide reports that her recurring reporting prep went from days to hours.